# Change review: wind-down settings for an MDM-managed Claude Desktop on 3P fleet

**Context.** A company has moved from Claude Enterprise to Claude Desktop on 3P, where the desktop app sends inference through the company's cloud provider. Devices get settings from an MDM profile, not the Enterprise Admin Console, and some have not updated yet. The request, written as key and value shorthand:

```
deploymentMode = 3p
Network: block claude.ai and api.anthropic.com
```

**Comment 1.** `deploymentMode` needs Claude Desktop 4.16336.0 or later and belongs in the managed profile that sets the provider keys. Add `disableDeploymentModeChooser` until every device has updated. A bootstrap server would need it in its response too. Keep both keys off any device that uses the console.

**Comment 2.** The app's update feed comes from the two blocked hosts by default. Redirect it and allow releases.claude.com first, or turn off auto-update and ship versions yourself.

**Comment 3.** Web Fetch in Code sessions refuses a fetch when it cannot check the domain with api.anthropic.com. Skip that check before the block.

Revised request:

```
deploymentMode = 3p
disableDeploymentModeChooser = true
updateViaUpdatesHost = true
skipWebFetchPreflight = true
Network: allow releases.claude.com
Network, afterward: block claude.ai and api.anthropic.com
```

**Comment 4.** Claude Code CLI users are missing. Retire the server-managed settings and narrow `allowedProviders` in Claude Code managed settings to the new provider, except on computers where users stay signed in to claude.ai in Claude Desktop.

**Comment 5.** If the configuration misbehaves, use Help > Troubleshooting > Generate Diagnostic Report and send the file to the Anthropic account team. The report excludes conversations, but log lines can quote text from a file, a message, or a tool's output, so review the files before sending.